**Q: Does the advisor's model matter if only my main Claude model deals with the async tool calls? I assumed any advisor model would do.**

It matters. The advisor tool is supported with async tools on the Claude Messages API, but the advisor's `model` must itself support async tools whenever the request has any one of these:

- the wait tool
- a running result (sent while a call is still in progress)
- a late result (delivered afterward)

If one of them is present and the advisor's `model` lacks that support, the request returns a 400 error. Declaring the wait tool is enough to trigger the requirement, even before any result exists, so pick the advisor model with this in mind from the first request.